**Our dev and production environments are two separate Anthropic accounts. Can test transcripts from Claude Haiku 5.5, thinking included, be replayed in production?**

That depends on whether the two accounts are linked. Claude Haiku 5.5 binds each thinking block, the part of a response that holds the model's reasoning, to the account that generated it. A block works in that originating account and in any account linked to it, and nowhere else.

For your setup, thinking blocks created in the dev account work in production only if production is linked to dev. If the two accounts are unlinked, the Claude Haiku 5.5 thinking blocks in your saved test transcripts will not work on the production side.